Local paths for downloaded Managed Agents session files should come from IDs. A layout that follows this rule in Java is a `session_files` directory, one subfolder named after the session ID, and each file stored under its file ID. The human-readable name stays out of the path because the agent or the uploader chose it. With the Anthropic Java SDK, that name is `entry.filename()` on an entry of the beta file list, and it can be logged next to `entry.id()`.

```java
var outDir = Files.createDirectories(Path.of("session_files", session.id()));
for (var entry : page.autoPager()) {
    if (!entry.downloadable().orElse(false)) continue;
    try (var download = client.files().download(entry.id())) {
        Files.copy(download.body(), outDir.resolve(entry.id()), StandardCopyOption.REPLACE_EXISTING);
    }
    System.out.println(entry.id() + " " + entry.filename());
}
```